Claude Platform on AWS is an Anthropic-operated way to use Claude, and it offers same-day parity. It is distinct from Amazon Bedrock, and each of the two has its own feature availability. Web fetch, the server-side tool, is GA on Claude Platform on AWS and not supported on Bedrock. The `inference_geo` data residency parameter follows the same pattern, so a Bedrock limitation says nothing about Claude Platform on AWS.